After many rounds of condensed notes, a theoretical physicist suspects that a lemma proved only under an extra condition might be remembered as holding in general. The `/math-proof:siege` skill in the math-proof plugin has a retrieval rule for this risk. Its premise is that the running summary, which the judge sub-agent rewrites each round, "is a compression and can drop or invert what a result actually said". So whenever the judge relies on or contradicts a prior result, it is told to read that result's answer file first and work from what the file actually says, not from the summary's paraphrase. The rule covers four places: the summary rewrite, a line in the ledger of claims, the choice of target for the next round, and a decision to conclude.